The Claude page in the Google Cloud console, **APIs & Services**, and the gcloud CLI each let you enable the two services for Claude Models on Google Cloud (Anthropic managed). The CLI form is:

```bash
gcloud services enable claude.googleapis.com \
  anthropic-managed-claude.cloudpartnerservices.goog \
  --project=my-project-id
```

Substitute your project ID for `my-project-id`. Should gcloud be unable to find `anthropic-managed-claude.cloudpartnerservices.goog`, run the command as the account that completed the Marketplace purchase, or contact your Anthropic account representative.